**The `mcp_tool_listing` content block**

`BetaMCPToolListingBlock` (`type: "mcp_tool_listing"`) is a content block in a beta Messages API response. It holds the tool listing that the server fetched from an MCP (Model Context Protocol) server while producing that response. The block has an `mcp_server_name` string and a `tools` array, and each entry has `name`, `input_schema` and an optional `description`. An example with illustrative names:

```json
{
  "type": "mcp_tool_listing",
  "mcp_server_name": "inventory",
  "tools": [
    {"name": "find_item", "input_schema": {"type": "object"}, "description": "Looks up an item."}
  ]
}
```